Tunnel clients on an MCP tunnel in Claude Enterprise are limited to 4 at a time, and each pod or host that runs the tunnel stack counts as one. The number to actually run is 3 at most, totaled across all clusters and hosts, because a change can add a client. Above 4, a tunnel client can connect at first and then be refused at a later reconnection.